Double-digit productivity gains came from extending AI-first development beyond prototypes to production codebases, according to an Anthropic customer case study. The company reporting them is Zencoder, which builds AI coding agents for professional developers. The toolkit behind the result appears in the case study under two names: its title says Claude Code SDK, while its heading label and one of its lists say Claude Agent SDK.